**Q: If I don't customize anything, what is Claude told to write when the API compacts my conversation?**

The Claude API's compaction feature (the `compact_20260112` context edit) uses this default summarization prompt:

```
You have written a partial transcript for the initial task above. Please write a summary of the transcript. The purpose of this summary is to provide continuity so you can continue to make progress towards solving the task in a future context, where the raw history above may not be accessible and will be replaced with this summary. Write down anything that would be helpful, including the state, next steps, learnings etc. You must wrap your summary in a <summary></summary> block.
```

The prompt aims at continuity: the summary stands in for raw history that may no longer be accessible. Setting the `instructions` parameter replaces this prompt entirely rather than adding to it.